**Q: After I verify my age for Claude, what does Anthropic actually hold on to? A copy of my ID? Nothing at all?**

Neither. Anthropic does not store your ID or your image from the age check for Claude, its consumer product. It does retain the result of the check along with details about it, and those details can include the method used, for example facial age estimation or ID verification. The selfie, document images and any biometric information are deleted by the third-party provider, Yoti or Persona, after your age is checked.